# Worked Example: Reviewing Pull Request 123 with review-pr

The `review-pr` slash command in the anthropics/claude-cookbooks repository gives Claude a procedure for reviewing a pull request (PR). This example follows the shell commands that result when `$ARGUMENTS`, the command's input, is the illustrative PR number 123.

**Getting the code.** The first instruction is to check out the PR:

```
gh pr checkout 123
```

**Reading the context.** Two further commands supply the PR's details and its diff:

```
gh pr view 123
gh pr diff 123
```

**Asking before publishing.** Once the review has been written and shown, nothing goes to GitHub yet. Claude is told to call the AskUserQuestion tool with two questions: whether the user wants the review posted, and which action applies, APPROVE, REQUEST_CHANGES or COMMENT. In this example the user confirms and picks REQUEST_CHANGES. Without that confirmation, the review would stay unposted.

**Publishing.** The posting command carries the review text in `--body` and one flag that matches the user's choice:

```
gh pr review 123 --body "YOUR_REVIEW_BODY" --request-changes
```

`YOUR_REVIEW_BODY` stands for the review text. A choice of APPROVE would have used `--approve`, and a choice of COMMENT only would have used `--comment`.

**Interpreting silence.** The terminal shows nothing after this last command. According to the `review-pr` file, `gh pr review` produces no output on success, so the empty result indicates that the review was posted. Claude is told to run the command a single time and not to retry because output is missing.